When a plugin shows up in Claude Code but its skills don't, two mistakes account for it. One is placement: the folder of skills was nested within `.claude-plugin/`. The other is in the `plugin.json` manifest, where a `skills` entry names a file. To repair the first, move `skills/` up to the plugin root, the plugin's own directory. To repair the second, make every `skills` entry reference a directory holding a `SKILL.md`. The last step in both cases is the session command `/reload-plugins`.